**Strict tools and ZDR: separate rules?**

*I don't ask Claude for JSON responses at all. I only set `strict: true` on my tool definitions, so I figured the retention terms for structured outputs have nothing to do with me.*

They do cover you. Strict tool use, meaning `strict: true` on tools, runs through the same grammar pipeline as structured outputs, the Claude Platform feature that makes Claude's response follow a JSON schema. Both therefore share the same qualified zero data retention (ZDR) eligibility. Your prompts and Claude's outputs are not stored. Only the JSON schema is cached, and it stays cached for up to 24 hours since its last use. Restrictions also apply to the models designated as Covered Models.